Dynamic content above a cache breakpoint breaks Claude API prompt caching, so a test whose second request differs from its first cannot give a clean answer. A fair test repeats the request byte for byte. It also uses a request that resembles what the project actually sends, since the result is meant to describe that traffic. One representative request, sent twice with identical bytes, is the input of the scratch script known as a cache probe.